**Q: Is SCIM mandatory in the Claude for Government setup wizard? Our identity team is slow, and I can't find a field called "base URL" to send them anyway.**

It isn't mandatory. The Provisioning step of the tenant setup wizard is optional, though highly recommended. If your identity provider supports SCIM, connecting it here means accounts are created automatically.

The value you're looking for is on that step under a different name: the SCIM base URL is labeled **Tenant URL**.

You also don't have to wait for your identity team. The provider-side setup does not need to be finished before you move on to the next step of the wizard.